A surgeon considering a new advisory firm has sent over statements and a few paragraphs about her goals. The client service associate handling new business needs to get the advisor up to speed, give the analyst something to work from, and have a note ready on what to expect.

The Prospect intake skill in the Claude for Financial Advisors plugin produces material for this stage. The plugin, from Anthropic, bundles connectors to an advisor's tools with skills that each support a specific moment in the advisor's day.

Prospect intake organizes what a prospect shares into three pieces: a summary, an analyst handoff and a what-to-expect memo. With those prepared, the first meeting with the surgeon starts with the basics already in place.